Lena has just joined a software company as revenue operations lead. Product usage lives in Snowflake, deals live in Salesforce, and her habit is to export CSV files from each whenever she needs a chart.

Claude Data can query those systems for her, but she has to connect the data she wants to ask about before she creates anything. There are two kinds of source. One is a data warehouse, meaning the company's data platform, such as Amazon Redshift, BigQuery, ClickHouse, Databricks, or Snowflake. The other is any other app she has connected to Claude. Once Salesforce is connected, for example, she can ask for a dashboard of her Salesforce opportunities. Claude Data is available on Pro, Max, Ultra, Team, and Enterprise plans.